Putting 200,000 tokens into the prompt cache costs $2.50 with the 5-minute duration and $4 with the 1-hour duration, whereas the same tokens as plain input would cost $2. The arithmetic follows from three per-million-token prices: $12.50 for a 5m cache write, $20 for a 1h cache write and $10 for base input. That price set belongs to Claude Mythos 5, available to verified organizations only.